**Q: Admins can open every settings page in Claude Enterprise, right? Asking because I can't get into the Claude Meetings settings.**

Not every page. The Claude Meetings (beta) page in organization settings requires Owner access (Manage), and the built-in Admin role can't open it at all.

Owner access, itself in beta, is a permission on the Permissions tab of the role editor that gives a custom role all the admin permissions of an Owner. To use it, your member role must be set to "Custom" and you must be in a group assigned to that custom role. Owners, Primary Owners, and custom roles with Identity & Access set to "Can manage" can turn it on.